**Order and naming rules of the `components` list (Plugins API)**

The `components` field of a Claude Enterprise Plugins API plugin is a list of `{"type", "name", "description"}` objects for the version members are served. Entries are sorted by `type` in the order `skill`, `mcp_server`, `command`, `agent`, `hook`, `cli`, and then by name. Three types have special naming: an MCP server's `name` is its key in the manifest, a hook's is the event it runs on, and a CLI's is the executable's name. For these three, `description` is always `null`. When components are not recorded, the field itself is `null`.